A backend developer, Arjun, left a Claude Code session open on his iPhone when his company blocked the regular phone apps. Output keeps scrolling, and his admin asks why.

The Mobile app restriction setting, offered on Team and Enterprise plans, doesn't close everything already running. Claude Code and Cowork screens that were open can go on updating. Most stop within an hour, but on some older app versions an open Claude Code session has no time limit.

Two more gaps concern iPhones. Under the Block unmanaged apps option, some web content inside Claude for iOS, such as artifacts, may still open. On older Claude for iOS versions, files and images that were already on screen may also still open.